What should a Ruby developer add by default when starting a new project on Claude Fable 5.2? A plan for refusals, since the Claude API does not fall back on its own and a refused request goes no further. The default recommended for new `claude-fable-5-2` code is to opt in with the server-side `fallbacks` parameter, a beta feature. Where a provider lacks server-side support, the parameter is left out and the Anthropic Ruby SDK's middleware retries instead.

```ruby
response = client.beta.messages.create(
  model: :"claude-fable-5-2",
  max_tokens: 16000,
  messages: [{ role: "user", content: "List the main topics" }],
  fallbacks: [{model: "claude-opus-4-8"}],
  betas: ["server-side-fallback-2026-07-01"]
)
```